**Why tool-result clearing is low risk**

Tool-result clearing (beta) on the Claude API is one of the safest and lightest-touch ways to recover context space. It exists because tool results join the conversation history and count against the context budget on every turn that follows. The approach suits content that is re-fetchable, such as file contents the agent can re-read or API responses it can re-request. Should cleared data be needed later, the agent calls the tool again.